**Multiple identity providers and split domains in Claude centralized management**

Multiple identity providers and split domains are two beta features for Claude parent organizations enrolled in centralized management, on Enterprise plans and Claude Platform. With multiple identity providers, the parent organization connects more than one identity provider, and each has its own single sign-on (SSO) and its own directory sync. With split domains, one email domain is routed through several of those identity providers. A parent organization must be enrolled in centralized management to use either one.